A wedding-planning app asks Claude Sonnet 5.6 to draft thank-you notes. Its Claude API prompt pastes two model notes straight under the directions, and one of them contains the sentence "Please come visit us soon." Nothing marks where the directions stop and the samples start.

For current Claude models, including Claude 4.6 and later models and Claude Haiku 4.5, each sample belongs in `<example>` tags, and several samples go together inside `<examples>` tags. That markup lets Claude distinguish examples from instructions.

```xml
Write a thank-you note for the gift described by the user.

<examples>
  <example>Dear Ana, the teapot is lovely. Please come visit us soon.</example>
  <example>Dear Tom, your blanket already lives on our sofa.</example>
</examples>
```

With the tags in place, the invitation to visit is plainly part of a sample note.